A domain listed in a project's settings can join the domains already listed in user settings for Claude Code's sandboxed commands. The one condition is that Claude Code isn't ignoring repository entries. This happens because lists from different settings scopes get combined, a merge that Claude Code performs for every array sub-key of the `sandbox.network` object.